**Q: For an organization plugin's version, what's the difference between `retrieve` and `download` in the Anthropic Python SDK? I want the binary content.**

Use `download`. Both are beta methods on `client.beta.organization.plugins.versions`, but they reach different endpoints. The method `retrieve(version, *, plugin_id, **params)` calls GET /v1/organizations/plugins/{plugin_id}/versions/{version} and returns a `BetaPluginVersion` object. The method `download(version, *, plugin_id, **params)` calls GET /v1/organizations/plugins/{plugin_id}/versions/{version}/content and returns a `BinaryAPIResponse`.

Watch the argument order. Each takes `version` first and requires `plugin_id` as a keyword argument, even though the plugin ID appears earlier in the URL.

```python
versions = client.beta.organization.plugins.versions
info = versions.retrieve(version, plugin_id=plugin_id)     # BetaPluginVersion
content = versions.download(version, plugin_id=plugin_id)  # BinaryAPIResponse
```